A novel under analysis stays the same from request to request while the questions about it differ. In a Claude Message Batch built with the Anthropic Python SDK, the unchanging text belongs in one `system` list that is defined once and handed to each request's `MessageCreateParamsNonStreaming`. The questions go in `messages`. Prompt caching is added by giving the novel's text block `"cache_control": {"type": "ephemeral"}`.

```python
shared_system = [
    {"type": "text", "text": "You are a literary analyst."},
    {
        "type": "text",
        "text": novel_text,
        "cache_control": {"type": "ephemeral"}
    }
]

params = MessageCreateParamsNonStreaming(
    model="claude-opus-5-6",
    max_tokens=16000,
    system=shared_system,
    messages=[{"role": "user", "content": "Who narrates the first chapter?"}]
)
```